**Resuming a session on a different host**

On serverless platforms or stateless containers, the host that resumes a Claude Agent SDK session may not be the one that started it. For the second host to continue the session, the transcript has to be available in a shared backend of your own. The SDK copies transcripts there when you pass it a session store adapter, written `session_store` / `sessionStore`. Local disk remains the first write target of the Claude Code subprocess even with the adapter in place.